**Q: We've got a whole department building their own Claude Cowork workflows now, and I can't read everything they produce. How did Miro deal with that?**

Kate Hostetler, Senior Product Marketing Manager at Miro, addressed this in Anthropic's Q&A on Claude Cowork, the product that lets Claude work with local files and complete tasks autonomously. Her position is that once a whole team is building, no one can personally check every output. Standards therefore can't live in one person's head or in a review step at the end. They have to be written into the skills the team uses, so that they travel with the work no matter who runs it. She described Miro's shared skills as "a critical piece of team infrastructure."